**The `valid` field versus the HTTP status**

`valid` is the boolean that states the result in a report from Validate Plugin Marketplace Archive, the Claude API endpoint that checks a zipped plugin marketplace. The endpoint can respond with HTTP 200 while the body contains:

```json
"valid": false
```

A 200 status therefore does not show that the marketplace passed. The field is true when `marketplace.json` is well-formed and no plugin would be skipped by a synchronization, and warnings never make it false. The endpoint is available to Claude Enterprise organizations only, and not to those with HIPAA readiness enabled.